Take a Claude API request that reads a 200k-token document from the prompt cache and adds a 50-token question. Only the 50 uncached tokens contribute to measured input growth. Had the request written the document to the cache instead, those written tokens would have counted too. Output tokens are measured on their own, apart from input. These are the counting rules for ramp limits, which cap token usage growth on a model, and the input rule matches cache-aware ITPM (input tokens per minute).